**Asking for code-only responses**

Code-based grading expects a response made of just the requested code, without explanations, that parses as the intended language. One way to aim for such output is to be more specific in the prompt about the expected format. In the Claude Academy course "Claude with Google Cloud's Vertex AI", two instructions serve this purpose: "Respond only with Python, JSON, or a plain Regex" and "Do not add any comments or commentary or explanation".